**I'm about to call `GET /v1/compliance/apps/artifacts/{artifact_version_id}` in the Claude Compliance API. I assume the response includes the artifact's actual text or code along with the details about it?**

It does not. That endpoint returns metadata for the artifact version and leaves the content body out. You get an `ArtifactRetrieveResponse` object with descriptive fields like `title`, `artifact_type`, `size_bytes` and `md5`, but not the artifact itself.

To obtain the body, make a separate request to the sibling endpoint, which is the same path with `/content` added:

```
GET /v1/compliance/apps/artifacts/{artifact_version_id}/content
```